A product lead at a research firm finds that her AI tool gives shallow answers on large projects. Her first instinct is to shop for a smarter model, but a colleague asks whether the tool ever sees enough of the project's material in the first place.

The investment bank OffDeal faced that question and concluded that its deepest constraint was context, meaning the information a model has available while it works. According to Anthropic's case study on OffDeal, a single deal can involve more than a hundred million tokens of relevant information: buyer profiles, past transactions, financial documents and market data. Describing the period before the firm adopted the Claude Agent SDK, CEO Ori Eldarov said: "The gap was coming not from the model intelligence, but from context, lack of context." OffDeal's fix came through the Agent SDK's built-in context management.